To find out who has been given a Plugin that a member of a Claude Enterprise organization owns, an administrator asks the Claude Plugins API for that Plugin's shares. The answer covers grants to the whole organization, to an RBAC Group and to individual members, and the newest grant comes first. The request needs the Plugin's `plugin_`-prefixed ID in its path: `GET /v1/organizations/plugins/{plugin_id}/shares`. This endpoint is named List Plugin Shares. It is unavailable where HIPAA readiness is enabled, as is the rest of the Plugins API.